**Our Office agents run through Amazon Bedrock, not Claude.ai logins. How do we tell the add-in where our OpenTelemetry collector is?**

Yours is a direct provider deployment, one that authenticates against your own model provider (Amazon Bedrock, Google Vertex AI, or a gateway) rather than Claude.ai. These deployments supply the collector through one of three configuration channels:

1. A manifest URL parameter, added to the taskpane URL in your custom add-in manifest.
2. An Azure Entra ID directory extension, for per-user configuration.
3. A bootstrap endpoint response, returned by a JSON endpoint your organization hosts and the add-in calls at startup.

All three use the same two keys, `otlp_endpoint` for the collector's base URL and the optional `otlp_headers` for authentication headers. The channels apply to Microsoft Office deployments only. Google Workspace add-ins are configured separately.